**Q: Why does the claude-for-legal `comments` skill make such a fuss when a non-lawyer wants to submit a comment to a regulator? It's just feedback, isn't it?**

The skill treats it as more than feedback. Its warning to non-lawyers opens, "Submitting a comment or response to a regulator has legal consequences," and gives three reasons. The submission is a public statement of the company's position. It is on the record in the rulemaking or enforcement matter. Positions taken in it bind the company and can be used against it in subsequent proceedings.

This warning is part of a gate in the regulatory-legal plugin that applies, when the user's role is Non-lawyer, before a "filing" decision is logged or a draft is produced for submission.